**`getMediaStream()`, `getChatClient()` and `getRecordingClient()`**

These three getters on `client`, the `VideoClient` singleton of the Zoom Video SDK for Web, lead to the common tasks listed in the Zoom plugin's "Singleton Hierarchy: Navigation Guide". `getMediaStream()` returns the stream that starts the camera, mutes audio, attaches video and shares the screen. `getChatClient()` returns the object that sends chat messages, and `getRecordingClient()` returns the one that starts recording.

```js
const stream = client.getMediaStream();
stream.startVideo();
stream.muteAudio();
stream.attachVideo(userId, quality);
stream.startShareScreen(canvas);

const chatClient = client.getChatClient();
chatClient.send(message);

const recordingClient = client.getRecordingClient();
recordingClient.startCloudRecording();
```